Rosa runs database migration work through Claude Code and has `CLAUDE_CODE_RESUME_INTERRUPTED_TURN=1` set, so a turn that was cut short continues on its own. She would like Claude to be told, at that moment, to look at what is already finished before doing more.

The message is hers to change through the Claude Code environment variable `CLAUDE_CODE_RESUME_PROMPT`. By default, Claude Code sends `Continue from where you left off.` as the continuation message. Her version replaces it:

```bash
export CLAUDE_CODE_RESUME_PROMPT="Check which migrations already ran, then continue."
```

Claude Code uses this text in two cases: when `CLAUDE_CODE_RESUME_INTERRUPTED_TURN` continues an interrupted turn instead of resending its prompt, and when a deferred tool call is resumed with `-p`. Setting an empty string does not suppress the message; it brings back the default.